The think tool appears in two later steps of the hypothetical single-agent research example in Anthropic's guide "Building Effective AI Agents." After the first results arrive, Claude uses it for deeper analysis, notices that more specific data is needed, and runs refined follow-up web search and SQL database queries. Claude uses it again to cross-reference and synthesize the external and internal data. When producing the consolidated results, Claude relies on extended context capabilities to maintain the full conversation context.